An on-call engineer for an online auction app has two tickets about its Zoom video feature. In one, a seller's camera view stays frozen in the same state. In the other, calls have behaved unpredictably since last night's update.

The Zoom plugin's Video SDK React Native preflight runbook, in the anthropics/knowledge-work-plugins repository, has a fast decision tree that maps each symptom to likely causes. Stuck media state points to a listener binding or ordering issue, or to a permission or device problem. For that ticket the engineer can confirm that listeners are registered at initialization, before the join, then check permissions and the device.

Inconsistent behavior after an update points to a version mismatch between the wrapper and the native SDK, so the second ticket calls for checking that those two versions are compatible.